**Q: Am I right that `command-channel-status` in the Zoom Video SDK for Web just hands me a true/false value?**

You are. The `command-channel-status` event fires when the connection status of the command channel changes, the command channel being the route for custom messages between participants in a session. Its argument is a boolean: `true` when connected and `false` when disconnected. A `true` value tells you that it is safe to send commands.

```javascript
client.on('command-channel-status', (status) => {
    // status: boolean - true when connected, false when disconnected
    if (status) {
        // Safe to send commands now
    }
});
```

Register this listener after `client.join()` and `client.getCommandClient()`.